Picture step 3 of moving a Claude Enterprise MCP tunnel to a second Docker Compose project with no gap. The replacement's tunnel client has started, and `docker compose -p "$NEW" logs tunnel-client` prints its output, with `NEW` holding the second project's name. Seeing the connection authenticated is only half of a pass: the output needs `relay authenticated` and must be free of any `at capacity` line. If either half fails, halt there and leave the first project running. Take the new one down with `docker compose -p "${NEW:?}" down` before retrying, and fix or revert the edit right away.